To learn who watches a YouTube channel and how those viewers arrive, a Claude user needs audience data and traffic data. Traffic sources and the YouTube search terms behind them answer the second question. Splits by country, device, age, gender and subscribed status answer the first. The Claude marketplace plugin Windsor.ai for YouTube & Video provides both views.